The Usage and Cost Analytics API tracks an organization's token usage and costs. It serves Claude Console organizations and Claude Enterprise organizations alike. Anthropic's two product analytics APIs have a different focus: the Claude Code Analytics API reports Claude Code productivity metrics, and the Claude Enterprise Analytics API reports engagement, adoption, and cost across Claude products. For Claude Enterprise organizations, the Analytics API key, created in claude.ai with the `read:analytics` scope, also works with the Usage and Cost Analytics API.